A property-listings site writes descriptions with the Claude API from AKS pods. A second team now adds an Azure Functions job in the same Microsoft Entra tenant that signs in with a managed identity. The pods work, yet the new job's token exchange is rejected.

Both workloads use Workload Identity Federation, which swaps an Entra token for an Anthropic access token, and they rely on the tenant's federation issuer record. Their tokens differ in lifetime. The `client_credentials` tokens on the Entra Workload Identity path default to 60 to 90 minutes, while managed identity tokens carry up to 24 hours between `iat` and `exp`. The `7500` seconds set by the Claude Console wizard is too short for the latter.

For a tenant running both kinds of workload, set the issuer's `max_jwt_lifetime_seconds` to `86400`, which covers both paths. The edit is made on the **Issuers** tab of the Workload identity page.